**Q: What actually happens when the effort field is missing? Does Claude use one platform-wide level everywhere?**

No single level covers the whole platform. Effort is the setting that trades response thoroughness against token use, and its fallback depends on both the model and the product. A Messages API request without `output_config.effort` runs at that model's default level; Claude Sonnet 5.5, for example, defaults to `high` on the Claude API. Managed Agents also applies a default when you give no value, but for some models it differs from the Messages API default. The same model can therefore run at different levels in the two products. To avoid the mismatch, set `output_config.effort` in Messages API requests, and set `effort` on the agent's model object or in a session's model override in Managed Agents.